The design-system skill in Anthropic's Design plugin specifies a component's accessibility in three items, in both its document template and its extend template. The items are the ARIA role, the keyboard interactions and the way a screen reader announces the component. The document template names particular keys for the keyboard item:

```markdown
### Accessibility
- **Role**: [ARIA role]
- **Keyboard**: [Tab, Enter, Escape behavior]
- **Screen reader**: [Announced as...]
```